Which outside tools can Claude actually work with? Marcus, a high school debate coach, has been searching the web for an answer and finding scattered blog posts. He mostly uses the Claude desktop app on his laptop.

The place to look is the Claude Connectors directory, which lists the connectors that Anthropic and other providers offer. A connector links Claude to an outside app or service so that Claude can find information and take actions there. In a browser, the directory is at https://claude.ai/customize/connectors. In the Claude desktop app, Marcus selects **Customize** in the sidebar and then **Connectors**. His sidebar may show **Plugins** instead, and in that case he selects **Plugins** to reach the directory.